A retailer is moving its product-description generator to Azure. The migration plan includes submitting an overnight pile of catalog items as one bulk job and filling a settings dropdown by asking the API which models exist.

Both items need rethinking for Claude in Microsoft Foundry. Foundry supports most Claude features, but the Message Batches API and the Models API are on its unsupported list. Four more are also missing there: the Admin API, the advisor tool, Claude Managed Agents, and the Compliance API.

These six are unavailable on Foundry whichever hosting option the deployment uses, hosted on Azure or hosted on Anthropic, so switching hosting does not bring them back. The retailer can send its catalog items as ordinary Messages requests with `client.messages.create` and look up its deployments in the Foundry portal.